Checking a component at runtime in Anthropic's Verifiable React workshop sample (anthropics/cwc-workshops) relies on three declarations: which props it accepts, how to render it reproducibly, and what must be true once it is mounted. Props are described by a Zod schema. Named render configurations, called fixtures, may add imperative `act()` steps for interaction. Predicates over the mounted DOM are called invariants. Together these make up a VerifiableUnit, and every component or feature registers one in its own `.verify.ts` file under `src/verify/specs/`.